To catch typos early, the developer of a plant-care advice app adds a pre-flight script that checks deployment inputs. She needs the rules for two values in the CloudFormation template for an Enterprise Frontier Safeguards (EFS) Amazon S3 bucket on Claude Platform.

`BucketName` names the bucket that the stack creates. It takes lower-case letters, digits and hyphens, never dots:

```
^[a-z0-9][a-z0-9-]{1,61}[a-z0-9]$
```

It must equal the name entered in the Claude Console or, when another company registers the bucket, the name given to that company.

`OrganizationId` is the Anthropic organization id, such as a lower-case hyphenated UUID, and not an AWS Organizations id:

```
^[a-z0-9]([a-z0-9._-]{0,126}[a-z0-9])?$
```

Matching the pattern is not enough. Every assume-role call requires an external id made from this value, so it must be entered exactly as given. With any other value, Anthropic cannot use the roles.